**Decision Guide: How Yoodli Chose Models for Voice Roleplay**

Yoodli builds AI roleplays in which professionals rehearse high-stakes conversations with simulated personas. Anthropic's case study on Yoodli records the choices behind its model selection, and they can be read as a series of questions.

**What does a weak first session cost?** CTO Derek Sessions said that tools of this kind often have a single real chance to make a first impression with a team. Users who find the experience artificial or unhelpful quickly lose trust and are unlikely to return.

**Which matters more, speed or intelligence?** Both count in real-time conversation, but Yoodli's team found that conversational intelligence mattered even more than latency (response delay). A persona that slips out of character, makes unrealistic objections or answers generically loses the attention of experienced professionals.

**Was cost the deciding factor?** It was not; conversational quality was. "Claude felt the most human and realistic out of the box compared to other models we tested," Sessions said.

**Who should judge realism?** Yoodli's go-to-market team spent a lot of time testing roleplays alongside the engineers. Sales leaders who read transcripts and joined sessions could tell which model produced the most believable interactions. In several cases, customers picked Yoodli specifically for its roleplay quality.

**What if the small models are not good enough?** Earlier small models missed Yoodli's bar for realism, so the team used Claude Sonnet (version not given in the case study). It engineered around the latency by building fallback strategies and optimizing time-to-first-token, the wait before output begins.

**When did a faster model make sense?** Claude Haiku 4.5 resolved the tradeoff. Conversation quality stayed at the bar Sonnet had set, while faster replies kept learners in the flow and made sessions feel closer to real calls.